The founder of a consulting firm is comparing two ways to buy Claude for his staff: signing up on his own or going through a salesperson. He suspects that one route has a different per-person price, and he assumes that a monthly figure means a monthly charge. Neither guess holds for Claude Enterprise. All usage-based Enterprise plans, self-serve and sales-assisted alike, use the same seat pricing. A seat is priced per user per month, but it is billed annually, so the firm pays for its seats at the start of the annual billing cycle. He can drop seat price from his comparison and look at usage billing instead, which does differ: self-serve plans buy credits upfront, and sales-assisted plans receive a monthly invoice in arrears. The seat fee includes no usage on either route.